The "verbatim rule" is part of the `tabular-review` skill in Anthropic's `corporate-legal` plugin. It requires every column whose type is not `verbatim` (the type that already returns an exact quote) to capture, in a companion field, the exact source quote supporting its answer. The skill treats the cell as the interpretation and the quote as the evidence. Its reason is that the reviewer's job is to check whether the interpretation is the right read.